Closing case tickets with AI is something Block's operations team does through multi-tool data workflows, as Anthropic's case study describes. It works because any internal tool at Block can be given an MCP server, a connector that plugs the tool into a workflow. The agent that ties these different systems together over MCP is codename goose, Block's open source agent running Claude in Databricks.